Claude Sonnet 4 pricing on the Anthropic API had two levels when 1M token context launched in August 2025. Prompts of 200K tokens or fewer cost $3 per million input tokens and $15 per million output tokens. Prompts over 200K tokens cost $6 per million input tokens and $22.50 per million output tokens. Anthropic said the adjustment for longer prompts accounted for increased computational requirements.